The value of `anthropic-workspace-id`, a response header on the Claude API, links a request to its billing and throttling records. It confirms which workspace's usage, cost and rate limits the request counted toward. It also matches the `workspace_id` field in rows from the Usage and Cost Analytics API, and those rows carry this same ID when the workspace is the default one.